Role-based access for Claude Tag, Anthropic's beta Slack integration, is available on the Claude Enterprise plan and takes two steps. In **Organization settings > Claude Tag**, set Member Access to "Only members whose role allows it". Then grant the "Claude Tag in Slack" capability to a custom role. The restriction covers channel mentions of @Claude as well as direct messages.